**I thought Claude Code server-managed settings only affected Claude Code. Why did the desktop app's browser get restricted in chat after I changed them?**

Two keys reach further than Claude Code: `browserExternalPageTools` and `disableBrowserExternalNavigation`. The Claude desktop app reads both of them directly. If your Team or Enterprise organization sets either one in server-managed settings (the configuration an Owner manages in the claude.ai admin console), the desktop app's built-in browser is restricted in Cowork and in chat as well.

Look for those two keys in your configuration. Before setting either for Claude Code, account for its effect on people who use the built-in browser in Cowork or chat.